**Code review: refusal handling in a Python service on the Claude Messages API**

The change under review adds this check, written with the Anthropic Python SDK, to the main web handler:

```python
client = anthropic.Anthropic()

response = client.messages.create(
    model="claude-opus-5-6",
    max_tokens=1024,
    messages=[{"role": "user", "content": "How do I prevent buffer overflows in C?"}],
)

if response.stop_reason == "refusal":
    details = response.stop_details
    explanation = details.explanation if details else None
    print(explanation or "This request was declined.")
```

**What is right.** A refusal is a request declined by a safety classifier, and it arrives with HTTP status 200. Reading `stop_reason` before the content is the correct way to detect it.

**Comment 1: coverage.** The check exists in one handler only, and nothing here falls back, that is, sends the refused request to another model. The service also calls Claude from a retry handler, a background worker, two subagents and one tool implementation. Every one of those paths needs fallback of its own.

**Comment 2: where the setting lives.** The author proposes a global flag, cached at startup, to switch fallback on. Please configure fallback on each request instead. Shared flags and cached values can drift, and a request that ends up uncovered produces no error to tell us.

**Comment 3: schemas.** One worker sends a schema. Requests that use structured outputs or strict tool use can be refused without any fallback attempt, so that worker must still handle a final `refusal` after fallback is configured.

**Comment 4: metrics.** Our error rate won't move when refusals rise. Log every refusal, log every response that a fallback model served, and set an alert on the gap between those counts.